A slow fabric-stock lookup in a tailoring shop's order system sometimes returns after the agent has already wrapped up its step. The backend posts the answer anyway, receives a 400, and pages the on-call engineer.

The step is a workflow run's thread in Claude Managed Agents, using async tools (beta, header `managed-agents-2026-04-01`). When the server accepts that thread's result, it ends the thread's scripts and closes their calls, including the lookup that the backend was still working on. A result sent for such a call can return 400 once the server has archived the thread.

The 400 in this case reflects a call that was closed when the thread finished. The backend should recognize that situation, drop the late result, and stop paging for it.